Claude Opus 5.5 and Claude Fable 5.2 can be compared at the same effort level, `medium`, on Anthropic's internal agentic-coding benchmark. There Claude Opus 5.5, for which `medium` is the default, cost less than two thirds as much per attempt as Claude Fable 5.2. The Claude Fable 5.2 side of the comparison is one run only, and 369 of the 370 tasks were scored because of a setup-check failure.